Since her company's agent went live, Ingrid, who is responsible for its reliability, has been fielding questions about how it behaves with real users. She also needs to look after the alerts that report on its health.

For an Agentforce agent, both jobs belong to the `agentforce-observe` skill in the Agentforce ADLC plugin, listed in the Claude marketplace. The skill analyzes production Agentforce agent behavior using session traces and Data Cloud. It also manages Agent Health Monitoring (AHM) alerts. Its triggers include a user querying STDM session data or Data Cloud trace records.

When Ingrid asks about STDM session data or Data Cloud trace records for her live agent, she is making the kind of request that triggers `agentforce-observe`. Her alert work falls under the same skill through its AHM alert management.